**I've heard PayPal sends its own tax form. Does Anthropic's 1099 example leave it to the accountant to decide whether I still owe those contractors a 1099-NEC?**

Yes, it leaves that call to the accountant. The 2024 year-end 1099 worked example in the tax-season-organizer skill of Anthropic's Small Business plugin includes a payment processor note. According to that note, PayPal issues its own 1099-K to contractors receiving USD 600 or more in goods & services payments. The example does not settle the overlap. It says the accountant should confirm whether the business still needs to issue a 1099-NEC to those contractors or whether PayPal's 1099-K covers the reporting obligation. The note names two sample contractors, Jenna Torres and Northwind Design, and both remain in the 1099-NEC candidates table.